**Does my Inference hooks server get the uploaded file's bytes, and in what encoding?**

Sometimes. In a file frame (sent under file checks, in beta for Claude Enterprise organizations), `file.content` takes one of two forms, told apart by `type`.

For `base64`, the `data` field holds the entire file as the upload route received it. The encoding is base64 per RFC 4648 section 4, with padding.

For `not_sent`, there is a `reason` in place of the file:

```json
{
  "type": "not_sent",
  "reason": "not_enabled"
}
```

`not_enabled` means your organization hasn't turned content on, through the **Send file content** setting. `not_supported` means that upload route doesn't send content. The reason is `null` when neither applies. Your AI security server should handle both forms, since a route may not send content even after you enable it.